**Controlling a Claude Code terminal session from claude.ai or the Claude app**

An interactive session started from the Claude Code command line can be made controllable from claude.ai or the Claude app as well. The feature that allows this is Remote Control, and it is enabled at launch with `--remote-control` or its short form `--rc`. A session name may follow the flag but isn't required:

```bash
claude --rc
claude --remote-control "My Project"
```